A product manager with a large backlog of initiatives to compare, or one who needs a prioritization that is quantitative and can be defended, is pointed to a particular framework by the roadmap-update skill in the Product Management plugin (anthropics/knowledge-work-plugins). That framework is RICE, named for its four dimensions of Reach, Impact, Confidence and Effort. For a strategic bet whose impact is hard to estimate, the skill considers the method a weaker fit.